A person who is already logged in to your product can go directly to your permission screen, the page where they allow Claude to access their account, even when Claude's saved request includes `idp_hint=claude`. Treating them as logged out is also allowed. For everyone else in connector sign-up with Claude (beta), the parameter decides: with it, send your sign-in request to `auth.claude.com` immediately or after the optional Continue with Claude page; without it, display your login page. There, the Claude button starts the sign-in request, while another login method ends at the permission screen. This first-match order is the step of choosing what happens first.